To watch a subagent's response text appear live in Claude Managed Agents (beta), read that subagent's own thread stream, which is where its previews are emitted. The session thread stream is `GET /v1/sessions/{session_id}/threads/{thread_id}/stream`. The other stream endpoint, the session-level `GET /v1/sessions/{session_id}/events/stream`, supports previews too. On either one, the connection opts in by adding the `event_deltas[]` query parameter.